# Offensive testing with Claude Opus: Wiz, Palo Alto Networks and CrowdStrike

Offensive testing means attacking your own systems the way an adversary would, so that you find the exploitable paths first. Anthropic's May 21, 2026 article "How our partners are putting Opus to work for cybersecurity" described three partner offerings that apply Claude Opus to this work.

Wiz Red Agent is an AI-powered attacker. It uses Claude Opus to reason like a human pentester (penetration tester) across production web applications and APIs, analyzing application logic, chaining steps, and adapting to real-time server responses. Its target is the logic-driven flaw that traditional scanners miss. Wiz reported continuous pentesting in customer production across more than 150,000 production assets a week, with thousands of validated high- and critical-severity findings weekly and zero false positives. Each finding came with proof of exploitability and business context from the Wiz Security Graph.

Palo Alto Networks offers an expert-led service, Unit 42 Frontier AI Defense. It uses Claude Opus to find hidden vulnerabilities, map how they chain into critical attack paths, and build a roadmap for hardening against AI-enabled attacks. Alongside that exposure analysis come a benchmarked blueprint for machine-speed defense and hands-on transformation work.

CrowdStrike's Frontier AI Readiness and Resilience Service pairs Claude Opus with CrowdStrike's AI Red Team Services and proprietary agent frameworks. The service continuously hunts for latent zero-days (flaws for which no fix yet exists) in customer applications, validates findings, and accelerates remediation before new code reaches production. Anthropic described CrowdStrike's platform as trusted by more than 60% of the Fortune 500.